Suppose a Claude for Government tenant administrator wants a product setting that the tenant's organizations can't alter. The way to get that result is to lock the setting. Locking is done on the tenant-level Config page, which the administrator opens from the admin portal's tenant view by going to **Settings > Config**. Once the tenant administrator has locked a setting there, organizations in the tenant are unable to change it.